**Leads rather than authorities in clinic research**

Clinic students are meant to keep learning how to research and exercise judgment, only from a better starting point. For that teaching reason, and as an ethical safeguard, the README of Claude for Law School Clinics says that its research output does not present legal citations as authoritative. What the student receives is a set of leads and frameworks to check and build on. The command that produces them is `/research-start`.